**Just saved my first Inference hooks endpoint. What are the failure defaults, and do edits autosave?**

On the first save of an endpoint, Inference hooks (Claude Enterprise only) set **Mode** under **Failure handling** to **Allow the request** and the prompt verdict timeout to 5,000ms. **Allow the request** is the fail-open choice: when your AI security server is unreachable or its verdict times out, the request goes on to the model uninspected.

Saving works differently for the two controls. **Mode** is stored the moment you pick an option from the dropdown. A new value in **Prompt verdict timeout (ms)** is stored only when you click **Save changes**.